**Memory, past-chat search, projects, custom instructions, early testing: do I need to do all of these when my Claude model is retired?**

You don't. Anthropic says that not every strategy for adapting to a Claude model transition will be applicable in every circumstance. Its expectation is that, in most cases, some combination of them can help smooth the move from one model to the next. One person might test newer models early and enable memory, while another relies on a project that holds custom instructions and context. Anthropic encourages experimenting with these strategies, and with others of your own, to find what works best for you.